Hand-written cleanup code keeps growing in a wedding caterer's ordering system, because it has to dig a JSON object of portion counts out of each Claude Sonnet 5.5 reply. The developer wants a response the program can use directly.

Structured outputs fit, and they are the recommended choice wherever they're available. The response text is then JSON that matches the developer's schema, so there is nothing to parse out.

One consequence matters for portion math. Because the response text holds only the JSON, Claude Sonnet 5.5 can work the problem out only in its thinking. When it skips thinking, it can be less accurate on tasks that need a few steps of reasoning. The developer should pair structured outputs with adaptive thinking and either use `xhigh` effort or end the system prompt with `Think the problem through before you answer.`